**A conversation between a support lead and an engineer about Claude**

*Support lead:* Our overnight queue is the trouble. Covering every hour with people is hard to schedule and expensive.

*Engineer:* That matches a known reason to automate part of support with an LLM such as Claude. Staffing human agents continuously can be costly and challenging, while Claude provides support at all hours without fatigue. It also handles sudden jumps in query volume, so a peak period doesn't force us to hire and train extra staff.

*Support lead:* Would it sound like us? My agents already differ in how they phrase things.

*Engineer:* We can instruct Claude to represent our brand's tone and values consistently. Variation in communication style among human agents is exactly the contrast.

*Support lead:* Fine, but those points argue for an LLM in general. Why Claude over another one?

*Engineer:* There are three considerations. The first applies if we prioritize natural, nuanced conversation: Claude's language understanding allows context-aware exchanges that feel more human-like than chats with other LLMs. The second applies if we often get complex, open-ended queries. Claude covers a wide range of topics without producing scripted responses, and we wouldn't have to program every permutation of what a customer might type.

*Support lead:* And the third?

*Engineer:* Scalable multilingual support. Claude can converse in over 200 languages. We wouldn't maintain a separate chatbot or an extensive translation process for each language we support.

*Support lead:* Our customers rarely ask the same thing the same way, and many of them don't write in English, so all three apply.